`leaveSession` is the second-to-last step in the React Native Zoom Video SDK sequence given by the video-sdk skill of the Zoom plugin, a partner-built Claude plugin in Anthropic's knowledge-work-plugins repository. It follows the helper operations that drive media and features, and after it the app cleans up SDK resources, which ends the integration's lifecycle:

```text
  -> helper operations
  -> leaveSession
  -> cleanup
```